**Q: Is there an endpoint that shows how much my organization has been using the Messages API, split up by time?**

A: Yes. Among the Claude API's beta Organization endpoints, the one you want is Get Messages Usage Report:

```
GET /v1/organizations/usage_report/messages
```

It returns a report of your organization's Messages API usage, aggregated into time buckets, so usage arrives grouped by period. Anthropic's API reference labels this endpoint "[Legacy]", which is worth knowing before you build on it. It reports usage. For Claude API costs in USD there is a separate endpoint, `GET /v1/organizations/cost_report`, which carries the same Legacy label.